# Anatomy of a Case Handoff Memo

The `/semester-handoff` skill in Anthropic's legal-clinic plugin (repository anthropics/claude-for-legal) fills one memo template per active case, so that an incoming law student can take over from an outgoing one.

**Header.** The memo opens with the case ID, practice area, outgoing student, incoming student, supervising attorney and client.

**Body.** Nine sections follow in this order:

1. Where we are
2. Pending deadlines
3. What's been done
4. What's open
5. Client relationship
6. Documents drafted / filed
7. Communications history summary
8. Professor's flags for incoming student
9. First-week priorities for incoming student

*Pending deadlines* come from the clinic's `deadlines.yaml` and fill this table:

```markdown
| Due | Type | Description | Notes |
|---|---|---|---|
| [date] | [type] | [one-line] | [if tight: "URGENT — due within [N] days of semester start"] |
```

Confirming that these dates are accurate and owned is the incoming student's first job.

*What's open* holds pending decisions, research gaps and open communications. *Client relationship* records how often the student was in touch and whether by phone, email or in person, context such as language preference, trust-building notes and circumstances affecting scheduling, and any upcoming planned contact.

Two sections are short by instruction. Documents appear as "Pointers, not content," in this form:

```markdown
- [Date] [Document type] — [path or file reference] — [status: filed / drafted / in review queue]
```

The communications summary runs three lines, and the incoming student is expected to read the full client-comms log.

**Footer.** The memo ends with who prepared it, the date and, where the supervision model calls for it, the reviewing attorney.